Andrew Qu, Chief of Software at Vercel, said that being very descriptive with a skill's title and description matters a lot when an agent has many skills to choose from. Vercel will literally name a skill something like "aggregating product metrics month over month." When someone in Vercel's Slack channel asks the internal data science agent, d0, for total user growth over the past month, that request usually gets mapped to the right skill.